# Troubleshooting managed projects in Claude Desktop on 3P

These entries apply to Claude Desktop on third-party platforms (3P), version 20.10192.0 or later, where an administrator lists prepared projects in the `managedProjects` key. Most surprises trace back to one design point: each user has a personal copy of the project, kept on the device under **Projects**, and Claude receives that project's instructions in every task the user runs in it.

**Symptom: I edited an entry, but some users still see the old text.**
An edit reaches only the copies that the user has left alone. If a user changed the name, the description, or the instructions of their copy, your change doesn't arrive there. Users who haven't touched any of those three fields get the new version.

**Symptom: One user no longer has the project, although the entry is still in the configuration.**
That user may have deleted their copy. A deleted copy doesn't return for that user. An entry with a new `id` does put a project in front of them again, but it creates a new project for everyone, including the people who still have the original.

**Symptom: I took the entry out of `managedProjects`, and the project is still on users' devices.**
This is expected. Removing an entry doesn't withdraw the project, and users keep the copy they have.